# What uploads and what stays: content in Claude Duet for Mac

Content reaches a chat in Claude Duet for Mac by several routes, each with its own timing.

**Shared files.** The user attaches a file, drops it in, or opens it with the app.

**Window pictures.** Clicking "+" and choosing "Take Window Screenshot" attaches a picture of another app's window. Upload happens when the window is picked, and Claude sees the picture only when it is sent.

**Computer use screenshots.** With computer use, the beta feature for operating allowed apps, Claude takes screenshots while working, even on a locked Mac, and saves them with the conversation. On-screen text can be a prompt injection, meaning instructions meant to mislead Claude. Because Claude can do whatever an allowed app can do, it can change or delete files anywhere on the computer. Mistakes are possible, safeguards aren't perfect, and some actions can't be undone.

**Folder contents.** Folders added in Settings > This Mac can be searched and read, including while the Mac is locked, though adding one gives Claude no ability to change its files. Claude is designed to ask first unless "Always allow" is on. The files it uses are processed on Anthropic's servers. Removing the folder later doesn't remove what Claude found from the conversation.

**Calls.** Speech on a voice call, bystanders' included, can be saved in the chat, so people nearby should be told beforehand.

**After removal.** Uninstalling means logging out of each account, quitting, and moving the app from Applications to the Trash. The chats remain in the user's Claude account.